**Q: I'm new to Managed Agents. In the Sentry autofix quickstart, who approves the agent's shell commands?**

Nobody does. The quickstart (`managed-agents/sentry-autofix` in the anthropics/claude-quickstarts GitHub repository) starts a Claude Managed Agents session when a Sentry webhook reports a new error, and no one is watching a session like that at 3am. The shell therefore runs without per-command approval, and the pull request you review serves as the checkpoint.

There is a risk to contain: the sandbox reads error text that anyone able to send your service a request can write. Four things limit what an injected instruction could do: a ruleset on the base branch, the host server opening the pull request, credentials held outside the sandbox, and an environment with no route out.